The Jitter connector's Claude marketplace listing suggests five kinds of request for Claude in the Jitter motion design platform. "From brief to content" turns a product launch brief into animated social posts. "On-brand creation" uses brand guidelines to make an animated announcement. "Content at scale" produces campaign variations with different headlines and calls to action. "Repurpose content" adapts an animation into square, vertical and widescreen formats. "Iterate on existing work" finds a file and revises its animations.